A support ticket reaches Oskar: a developer types `/resume` in a Claude Desktop SSH session to continue Claude Code work saved on a Linux host, and the command doesn't appear. The company routes Amazon Bedrock traffic through an internal gateway.

The gateway explains it. Resuming a host-saved session, available from Claude Desktop 6.28899.6, needs the device to send requests straight to Amazon Bedrock. That means `inferenceProvider` is `bedrock` or `mantle`, and `inferenceBedrockBaseUrl` is either unset or names Amazon's own Bedrock endpoint. A proxy or gateway address doesn't count, and it hides `/resume`. Identity provider sign-in doesn't qualify either, because it needs a proxy address. To offer the command, Oskar would have to unset `inferenceBedrockBaseUrl` or point it at Amazon's endpoint. A VPC endpoint for `bedrock-runtime` also counts.